A developer inherits a marketing-copy product whose customers pay for their own Claude usage. Reviewing the app's settings in the Claude Console, he notices an older-looking permission listed alongside the current billing one. His instinct is to remove it, see whether anything breaks, and restore it if so.

That experiment can't be rolled back. The product uses Linked billing, the beta feature on the Claude API through which customers pay via their own Claude organization. Its current scope is `billing:attribution`, which lets the OAuth app bill customers. An app's **Permissions** tab may also list `org:billing_attribution`, a deprecated scope.

Removing `org:billing_attribution` is permanent. He should therefore find out whether his app still uses the deprecated scope before he removes it, since putting it back is not an option.